Claude Code Action, kept in the GitHub repository anthropics/claude-code-action, runs Claude Code on GitHub pull requests and issues, and it has Claude communicate through one comment. Claude updates that single initial comment with its progress and then with its results. Posting multiple comments is on the action's list of things Claude cannot do, because Claude acts only by updating the comment it started with.